**API version 2026-10-21 and the C# Vertex package**

Moving a C# project on Vertex AI from a 0.x release of the Anthropic C# SDK's Vertex package, such as 0.7.0, to a 1.x release crosses a breaking change. The change flagged as breaking was support for a new API version, 2026-10-21. It was introduced in Anthropic.Vertex 1.0.0, released on 2026-10-21.